**Q: For the interactive HTML charts in claude-tag-data-viz, I can leave the vertical axis at its defaults even when my numbers go negative, can't I?**

No, that is a case the plugin's graphing skill warns about. Its interactive charts use Recharts, and Recharts y domains (the range of values the vertical axis covers) default to starting at zero. The skill says to pass an explicit `domain` on the YAxis when the data is negative or log scaled. The skill's example component, where `e` is `React.createElement` and `R` is `window.Recharts`, creates the axis with no props:

```js
e(R.YAxis, null)
```

For negative or log-scaled data, that `null` has to be replaced by a props object that sets `domain`.